A free account is the starting point offered to newcomers who want their client books and firm permissions in Claude but are not yet signed up. That offer comes from a plugin listing in the Claude marketplace, which tells people lacking an account that they can create one for free in order to begin. The product concerned is Intuit Accountant Suite.